When Claude Code is heading the wrong way, lacks a piece of background, or has chosen an approach that the user would rather replace, there is no need to wait until the task finishes. The user can break in at any moment to redirect Claude, add context, or request another approach. This works because the person is part of the agentic loop, Claude Code's repeating cycle of gathering context, acting and verifying.